**Q: What is Kodif, and what does it have to do with Claude?**

Kodif is a customer support automation platform founded by a former Uber engineering leader. It runs Claude through Amazon Bedrock, an AWS service, and uses it to power AI agents that handle support tickets. Anthropic's case study on Kodif says those agents automate up to 90% of support tickets, so 90% is the top of the reported range and not a typical result for every client. Kodif's aim goes beyond reducing workload: the company wants to turn support departments, traditionally treated as cost centers, into sources of revenue and business intelligence.